The initiating-coverage skill's quality checklist in Anthropic's anthropics/financial-services repository requires an initiation report to spend 2,000-3,000 words documenting all of its assumptions. The items to cover are revenue growth assumptions by category and geography, margin assumptions with a bridge showing their drivers, working capital assumptions and CapEx (capital expenditure) assumptions. Each assumption must carry a specific quantification.